Suppose you ask Claude in the Claude Code chat panel in VS Code which tabs you have open, and it can't tell you. One common explanation lies in the extension's settings, where a single option blocks tab listing for as long as it's switched off. The option to check is the **Attach Open File** setting.